Marisol runs a two-person studio that makes a meditation timer for phones. Before planning next year's work, she wants Claude to help her understand the market on both iPhone and Android, and she wonders whether a ready-made add-on exists for that.

The Claude marketplace lists a plugin called ASOSpy that fits her question. Its listing describes it as "App Store and Google Play market intelligence for Claude," so it covers the two stores where her timer competes. The plugin works through the ASOSpy MCP server, which is the connection that brings ASOSpy's store data to Claude. It also comes with six research skills.

For Marisol, that means one plugin supplies both pieces: the MCP server that carries the App Store and Google Play data, and the six skills for research. The listing is at https://claude.com/marketplace/plugins/asospy.